# Code review: annotating a Java class for Claude structured outputs

This class is passed to `outputConfig(Class<T>)` in the Claude Java SDK, which derives the JSON schema that Claude's reply follows.

```java
static class Book {
    public String title;
    public List<String> authors;
    public String publicationDate;
    public String genre;      // our code fills this in later
    private String series;    // Claude should supply this
}
```

**`genre`:** The field is `public`, so it lands in the schema even though the application sets it. Mark it `@JsonIgnore` to keep it out.

**`series`:** This is the reverse problem. A non-`public` field with no `public` getter is skipped, and `@JsonProperty` is what includes it.

**Descriptions:** The schema explains nothing yet. From `com.fasterxml.jackson.annotation`, put `@JsonClassDescription` on the class and `@JsonPropertyDescription` on any field or getter that needs a gloss.

**Constraints:** Swagger Core (OpenAPI 3) supplies type-specific constraints through `@Schema` and `@ArraySchema`, found in `io.swagger.v3.oas.annotations.media`.

Suggested revision:

```java
@JsonClassDescription("The details of one published book")
static class Book {
    public String title;

    @ArraySchema(minItems = 1)
    public List<String> authors;

    @JsonPropertyDescription("The date the book was first published")
    @Schema(format = "date")
    public String publicationDate;

    @JsonIgnore
    public String genre;

    @JsonProperty
    private String series;
}
```

**Mixing libraries:** `publicationDate` now has one annotation from each library, and they set different schema fields, so both apply. If a later edit has Jackson and Swagger setting the same schema field, the SDK uses Jackson's value.